While inspecting browser storage on an accountant's PC, a desktop support engineer finds two nearly identical database names and is tempted to treat one as leftover clutter. The second one, `claude-chat-history-second`, belongs to Claude for M365 and may hold real conversations.

The add-in normally saves conversation transcripts in the IndexedDB database `claude-chat-history`. On a device where the browser couldn't create that database, it uses `claude-chat-history-second`. The contents are of the same kind, and the scope is the same too: one user, one organization, one Office app. After the fallback has happened, both databases can hold conversations, so the engineer should count both when listing where the accountant's chat history lives on that machine.